**People on my team keep saying their model choice doesn't stick: every new conversation starts on the default again. Would the audit records explain that?**

They may. In the Compliance API feed (`GET /v1/compliance/activities`), find the latest `org_model_default_updated` activity, the record of an administrator changing a default model setting for the organization or a role. Check its boolean `override_user_selection`. When it is `true`, the default is enforced as a fixed default, and whatever model a member picked is reset each time a new conversation begins, which matches what your team describes. When it is `false`, the default isn't enforced that way. The `principal_type` field shows whether the default covers the whole organization or one role.